A fallback for every single point of failure and a runbook a second person has performed are two of five items in a review offered by a Claude marketplace plugin. The remaining three are the team's own past rule, the asset with its numbers, and what stays protected along with who may touch it. The listing calls this a "plain-verdict review", and a request to have the Steward take a look prompts it. The plugin that gives it is What If the Steward Built This, by Lex from SigmaStudioz.